**A request with a tool and no execution loop**

This Python SDK request gives Claude Opus 5.6 a tool, yet the program contains nothing that executes a tool call:

```python
client = anthropic.Anthropic()
response = client.messages.create(
    model="claude-opus-5-6",
    max_tokens=4096,
    tools=[{"type": "web_search_20260209", "name": "web_search"}],
    messages=[{"role": "user", "content": "What is the latest on the Mars rover?"}],
)
print(response.content)
```

Execution happens on Anthropic's side, and cited results arrive in the same response. Tools that work this way are called server tools: web search, web fetch, code execution, advisor, tool search, and the MCP connector. Results may not come back directly if Claude groups the call in parallel with one of your client tools, the tools your application executes.